**Nine tools, two transports, five changes**

Someone who set up the old `cma-mcp` example from claude-cookbooks can expect all nine tools to behave as they did, and the stdio and HTTP transports too. The differences are confined to five setup points, which cover the directory, the token variable, the address the HTTP server binds, an optional limit on agents, and environment creation. These numbers describe the move of the Managed Agents MCP server, the Claude Managed Agents example that Anthropic now keeps in claude-quickstarts.